Engineering manager Lucia is explaining a new setup to her team. Because outbound traffic from their Claude Code sessions now passes through a gateway on their own servers, a colleague concludes that the files Claude opens and the commands it types stay inside the building.

The conclusion is wrong. What Claude reads and writes in a Claude Code session reaches Anthropic, such as in the session's transcript, with or without the self-hosted Agent Proxy. The proxy runs in the team's network, but the API calls passing through it include model calls and the transcript, and Anthropic holds that transcript. Even when a request hook blocks a request so that the proxy doesn't send it to Anthropic, the command that made the request still reaches Anthropic, and what the hook returns can appear in the transcript.